How many tokens did each model use, day by day, in the first week of January 2025? A Claude Console organization with an Admin API key stored in `ANTHROPIC_ADMIN_KEY` can answer that in cURL:

```bash
curl "https://api.anthropic.com/v1/organizations/usage_report/messages?\
starting_at=2025-01-01T00:00:00Z&\
ending_at=2025-01-08T00:00:00Z&\
group_by[]=model&\
bucket_width=1d" \
  -H "anthropic-version: 2026-10-21" \
  -H "x-api-key: $ANTHROPIC_ADMIN_KEY"
```

The per-model split comes from `group_by[]=model` and the daily interval from `bucket_width=1d`. This is the usage endpoint of the Usage and Cost API, which is legacy.